When you want a single usage and cost total for a group of claude.ai projects, and you want your own software to label those projects, you're relying on a feature that is still in beta. It's the Admin API for project tags, and access is limited to Claude Enterprise organizations that are eligible. In the Python SDK, its calls sit under `client.beta.organization.apps`, as in `client.beta.organization.apps.projects.tags.update`. The name to record for its beta header is `ce-project-tags-2026-10-09`.